**`Dependency "<dep>" is disabled` and `Requires "<dep>" <range>, installed <version>`**

Both of these Claude Code plugin errors concern a dependency that is already installed. `Dependency "<dep>" is disabled` means the dependency is turned off; enable it, or uninstall the plugin that needs it. `Requires "<dep>" <range>, installed <version>` means the dependency's installed version falls outside the range the plugin declares; update the dependency to a version in that range, or uninstall the plugin.